Two coding jobs can call for different Claude models. Refactoring at large scale, or running an autonomous coding agent for multiple hours, is complex agentic work, as are complex systems engineering, vision-heavy workflows, and computer use. These point to Claude Opus 5.6. A bug fix or a targeted piece of generated code is well-scoped work that wants both speed and capability, and so are data analysis, content creation, visual understanding, and agentic tool use. These point to Claude Sonnet 5.6.